A team lead at an insurance software vendor is moving twelve developers from personal Claude Max plans to the company's Azure setup. He wants to warn them what will disappear from Claude Code.

Once they set `CLAUDE_CODE_USE_FOUNDRY`, their provider is Microsoft Foundry. The largest loss is the group of features that require a Claude subscription, meaning a claude.ai sign-in. Examples are cloud sessions, Remote Control, the Chrome extension, and voice dictation. Desktop is a partial exception, reachable only through Claude Desktop on 3P.

Claude Code on Microsoft Foundry also lacks fast mode, the deprecated Advisor, Channels, the analytics dashboard, server-managed settings, and the `/design-sync` and `/import` commands. His warning can end with what stays: the CLI, the VS Code and JetBrains extensions, hooks, and skills work on every provider, and web search is available on Microsoft Foundry.